Silence past a reasonable timeout counts as an answer when a Model Context Protocol (MCP) client probes a stdio server with `server/discover`. So does any error that is not a recognized modern JSON-RPC error (`UnsupportedProtocolVersionError` is an example of a recognized one). Specification 2026-07-28 treats either result as the sign of a legacy server. A client that handles both modern per-request-metadata versions and a legacy version then switches to the `initialize` handshake.